**How to write a helper for a beta or unreleased feature in anthropic-sdk-rust**

These steps follow the CLAUDE.md contributor rules of the Anthropic SDK for Rust, including rules it shares with the other Claude SDKs and the CLI.

1. **Target the right branch.** An unreleased API feature has a branch of its own, and hand-written work for that feature goes against it. Such branches get force-pushed, so rebase like this:

   ```
   git rebase --onto <new-base> <old-base-sha>
   ```

2. **Add the beta value yourself.** A method for a beta API adds that API's `anthropic-beta` value by default and joins it with the betas the caller passed. A helper that depends on a beta does the same. It doesn't ask the caller to supply the value.

3. **Treat list headers as lists.** Two headers hold a list, `anthropic-beta` and `x-stainless-helper`, and both are comma-joined. Merge `x-stainless-helper` through the helper that already exists for it.

4. **Keep the `x-stainless-helper` values as they are.** The other SDKs use the same values and telemetry matches on them, so none may be renamed.

5. **Check the twin.** Stable and beta run in parallel as copies. That covers the generated types and also the hand-written helpers built over them. After changing one side, check whether the other needs the same change.

6. **Check the other entry points.** The ways to create a message are copies too. Behavior added to `create` usually belongs on the streaming, parsing and tool-runner entry points as well.